Continue, modify or terminate: these are the three recommendations open to the data and safety monitoring board (DSMB) when interim analyses are part of a trial's plan. The board itself performs those analyses, while neither the sponsor nor the investigators are unblinded. An early stop carries a reporting duty covering why the trial ended, what the results were and which analyses were run. Anthropic's clinical-trial-protocol skill, in the life-sciences repository, sets out this arrangement in section 9.4.6.